A call to `TryGetHeaderValues` fits in an `if` condition: the header name is the first argument, and the values come back through an `out` parameter. In the Anthropic C# SDK, it is called on the raw HTTP response that `WithRawResponse` returns for a Claude API request. `string.Join` combines the values for printing.

```csharp
using var response = await client.WithRawResponse.Messages.Create(new MessageCreateParams
{
    Model = "claude-opus-5-6",
    MaxTokens = 1024,
    Messages = [new UserMessageParam { Content = "Hello" }],
});

if (response.TryGetHeaderValues("anthropic-ratelimit-requests-remaining", out var values))
{
    Console.WriteLine(string.Join(", ", values));
}
```